**Q: Isn't webhook delivery just strictly better than polling and streaming for MCP events? Why not use it everywhere?**

No single mode wins everywhere. SEP-3415, the Model Context Protocol (MCP) Events extension proposal created 2026-10-05, states that none of its three delivery modes subsumes another, and each has a deployment it fails. A client behind NAT cannot receive webhooks, the mode in which the server POSTs events to a callback URL. A serverless server cannot push, because push (`events/stream`) depends on a long-lived request. A battery- or cost-sensitive client should not poll with repeated `events/poll` requests. Choose according to what your server and client can actually do, and according to the modes that the event type advertises in `events/list`.